`with_middleware()` in the Anthropic Python SDK returns a copy of the client in which the client's own middleware (request and response interceptors) comes first and the added middleware comes last. The client's middleware therefore wraps the addition. Every Anthropic SDK except C# orders per-request middleware this way. The copy shares the client's HTTP client, so don't close it.

```python
from anthropic import Anthropic

def log(request, call_next):
    print("log before")
    response = call_next(request)
    print("log after")
    return response

def timing(request, call_next):
    print("timing before")
    response = call_next(request)
    print("timing after")
    return response

client = Anthropic(middleware=[log])
message = client.with_middleware(timing).messages.create(  # log wraps timing
    model="claude-opus-5-6",
    max_tokens=1024,
    messages=[{"role": "user", "content": "Hello, Claude"}],
)
```